**Swapping or dropping an organization-provided MCP server for one Claude Code run**

A Claude Code user can replace a server from the `managedMcpServers` managed setting (v2.1.259 or later) for a single run by passing a same-named server, which must then pass the `allowedMcpServers` check. The flag for this is `--mcp-config`. To run without provided servers or any other configured server, the flag is `--strict-mcp-config`. Both options assume no `managed-mcp.json` is deployed. With that exclusive-control file in place and readable, passing servers through `--mcp-config` on a workstation makes Claude Code exit at startup, and `--strict-mcp-config` exits on workstations and in cloud sessions alike.